A release engineer tracing traffic notices that Claude's clones and pull request calls leave the company proxy bound for Anthropic instead of GitHub. Even a call to the company's GitHub Enterprise server went that way, from a session whose repositories all live on github.com.

This is the GitHub relay in Claude Tag's self-hosted Agent Proxy (public beta, for sessions in a self-hosted environment). When a session uses Anthropic-managed git, meaning Anthropic makes the session's GitHub requests, the proxy decrypts requests to github.com and to GitHub's API, upload, and archive hosts. It sends each to Anthropic whole, and Anthropic makes the request as the session's GitHub identity. These can include requests to a GitHub Enterprise host the organization has registered with Claude. Tools other than git are relayed too when they trust the proxy's interception certificate authority (CA).